**Two services, both on the Claude API. One feeds JSON into code with a fixed schema; the other produces looser write-ups whose layout a schema can't capture. Same formatting approach for both?**

Treat them differently. The first service should use structured outputs, the Claude API feature recommended whenever the reply has to be JSON that conforms to a schema. Confirm that your model supports it.

The second service is the case for prompt-based consistency techniques, which are the alternative when you need more flexibility than a schema allows. You can define the layout precisely in the prompt with XML or a custom template, or supply examples of the output you want. Prefilling the `Assistant` turn is another such technique, but Claude 4.6 and later models and Claude Mythos Preview do not support it.